**Q: The clearance skill in Anthropic's IP Counsel plugin keeps insisting it isn't a "clearance opinion." What would a real one involve that this triage doesn't?**

According to the `clearance` skill in the `ip-legal` plugin of anthropics/claude-for-legal, a trademark clearance opinion has two ingredients. One is a full professional search, covering TESS, state registries, common law sources, international registries, domain and social, and trade dress and design marks where relevant. The other is attorney judgment on likelihood of confusion, which the skill says depends on factors that a structured triage cannot fully assess. The skill offers a first pass only: a knockout check for intrinsic bars, a similar-marks search on whatever is connected, and flagged confusion factors.